**Style rules for a shared schema repository targeting Claude 5.5 and earlier**

Teams that keep JSON schemas for structured outputs in one repository can enforce the following rules in review. They apply to schemas sent to Claude Mythos Preview or a model numbered 5.5 or lower, such as Claude Haiku 5.5, both as JSON output schemas and as strict tools (tools with `strict: true`).

**Rule 1: no enum entries that differ only by case.** Output capitalization can depart from the schema on these models, so `"High Priority"` and `"High priority"` cannot be told apart reliably. Consumers compare values case-insensitively. A Python check:

```python
def has_case_duplicates(values):
    return len({v.lower() for v in values}) != len(values)
```

**Rule 2: JSON Schema keywords only.** Reject `nullable` from OpenAPI and similar extensions. Most of them are accepted up to version 5.5, but they produce an error on later models.

**Rule 3: stay within the per-request limits.** Additional internal limits also apply.

| Counted item | Maximum |
| --- | --- |
| Tools with `strict: true` (non-strict tools are exempt) | 20 |
| Parameters absent from `required`, across strict tool schemas and JSON output schemas | 24 |
| Parameters with union types | 16 |

**Rule 4: justify every optional parameter.** Schemas are compiled into a grammar, and one optional parameter roughly doubles a portion of its state space. When a request reaches 24 optional parameters, or fails with `Schema is too complex for compilation.`, the first remedy is to add parameters to `required`. Where a reasonable default always exists, such as a sort direction, consider requiring the parameter and having Claude state the default itself.